**I'm drawing an architecture diagram. Which arrows go to Anthropic when my sandbox worker is the MCP client?**

For Claude Managed Agents (beta) with an internal MCP server wrapped as custom tools, draw the MCP connection entirely on your side: it starts at the worker in your self-hosted sandbox and ends at the server on your network. No arrow from outside points at the MCP server.

Then show three kinds of data that Anthropic receives. The first is the set of tool definitions you declared on the agent. The second is the input of every tool call. The third is the result that your worker posts back once the server has answered. A diagram showing only the internal connection would leave out those three flows.